**We're about to push an update to one of our organization's Plugins on the Claude platform. My teammate says that once I upload the new files, members always get the new version no matter what. Is that right?**

Not always. The upload goes through Create Plugin Version in the beta organization Plugins API:

```
POST /v1/organizations/plugins/{plugin_id}/versions
```

This call adds a version to an organization-owned Plugin by uploading the new version's files. Your teammate is describing the usual outcome, in which the new version becomes the one served to members. There is one exception. If the Plugin's served version has been pinned, the upload still adds the version to the Plugin, but it does not become the version that members are served. Check for a pin before you assume that your update has reached members.